A Go developer sees a `Deprecated:` doc comment, a TypeScript developer a `@deprecated` JSDoc tag, a .NET developer `[Obsolete]`, and a Java developer `@Deprecated`. Native markers like these are how a Model Context Protocol deprecation reaches people who would otherwise discover the removal through breakage. The marker is due in the SDK's next release after the deprecating revision is released as Current, and it cites the deprecation SEP and earliest removal date if the mechanism allows. SEP-2596 (Final, created 2026-04-17) makes this a MUST for Tier 1 SDKs, the tier described in SEP-1730.